How can an administrator confirm that browser sign-in now works on a self-hosted Claude Managed Agents server? The check is to load the server's console and actually sign in. Finding the page is simple: look at where applications direct their API calls. When they call `https://cma.example.com`, the console URL is `https://cma.example.com/`.